Preparing for meetings, handling follow-up and drafting communications are tasks an advisor can hand to Claude using client context accumulated over years in a CRM, according to a quote in Anthropic's Claude for Financial Advisors announcement. The quote stressed that the work remains tied to the CRM on which the practice runs. The integration it describes is the one with Wealthbox.